Enum constants in the Anthropic Ruby SDK are always primitives while a program runs, yet they carry extra type information for Sorbet. The service tier constant below evaluates to `:auto`, and `T.reveal_type` reports `T.all(Anthropic::MessageCreateParams::ServiceTier, Symbol)` for it. Providing `T::Enum` instances isn't possible for a library that doesn't depend on `sorbet-runtime`, so the SDK supplies these values instead and calls them "tagged symbols."

```ruby
tier = Anthropic::MessageCreateParams::ServiceTier::AUTO
tier == :auto # => true
```